**When a gateway supplies the Google credentials**

Some gateways add Google credentials to requests on their own, which means Claude Code has no need to send a Google access token when it uses Claude Models on Google Cloud (Anthropic managed). For that arrangement, Claude Code offers an optional environment variable that stops it from sending the token. Set `CLAUDE_CODE_SKIP_ANTHROPIC_GOOGLE_CLOUD_AUTH` to `1` to turn this behavior on.